**Is the Zoom Video SDK for Web structured like the Windows one, starting from `IZoomVideoSDK`?**

No. The singleton hierarchy guide in the Zoom plugin's video-sdk skill, part of Anthropic's knowledge-work-plugins repository, gives the two SDKs different root objects, meaning the object you start from to reach everything else. On Windows that root is `IZoomVideoSDK`. On the Web you call `ZoomVideo.createClient()`, and the `VideoClient` it returns is the root:

```javascript
const client = ZoomVideo.createClient();
```

The trees also differ in depth. The guide puts the Windows SDK at 5 levels at most, while the Web SDK goes no more than 4 levels deep.